A university's research computing group hosts Claude Code sessions on its own cluster, and Elena manages the deployment. The configuration is mounted read-only from Kubernetes, and a setup step copies it into each session. She asks what to do before the next upgrade.

Claude Code 2.1.339 made a breaking change to how the self-hosted runner reads config mounted read-only from a Kubernetes ConfigMap or Secret. Before updating, Elena should review that config's settings, rules, hooks and `env`.

The release set two more requirements for Kubernetes-mounted config. Hook scripts need this mode:

```yaml
defaultMode: 0755
```

In addition, any step that links or copies the config into sessions should add only the files that are absent. Elena's copy step falls under that rule, so she checks that it skips files that are already there.